**Why recent claude.ai chats are missing from Claude Desktop on 3P**

A user who imported claude.ai history on Monday and kept chatting on claude.ai through the week will not find those newer chats in Claude Desktop on third-party (3P). The app holds only what was copied when the import ran, because every import is a single copy rather than an ongoing sync. To see the later activity in Claude Desktop, the user runs Import again from **Settings > Import & export**.